**Decision guide: diagnosing a deployed Zoom Team Chat integration**

The Zoom plugin for Claude, a partner-built plugin in Anthropic's `knowledge-work-plugins` GitHub repository, has a deployment troubleshooting guide in its team-chat skill. The questions below sort its advice by situation.

**Are webhooks timing out?** Webhooks are HTTP requests that notify an app of events. For timeouts the guide prescribes a fast response, with long-running work shifted into asynchronous jobs.

**Does the integration work locally but fail in production?** Look at the four causes the guide lists for this case:

- DNS or HTTPS is misconfigured.
- The environment is blocking outbound calls.
- Environment variables or secrets are missing.
- The wrong env file was loaded at runtime.

**Do the production addresses and paths need verifying?** The guide's quick production checklist gives the values to confirm.

| Item | What to confirm |
|---|---|
| OAuth token endpoint | It is `https://zoom.us/oauth/token` |
| User OAuth authorize URL | It is `https://zoom.us/oauth/authorize` |
| Current UI routes | They are `/team-chat/user-demo` and `/team-chat/bot-demo` |
| Reverse proxy | It forwards `/team-chat/api/*` correctly |

The first two rows concern OAuth, the protocol an app uses to get authorization and access tokens, and both addresses are on `zoom.us`. The other two rows concern paths under `/team-chat/`: two are user interface routes, and the wildcard pattern `/team-chat/api/*` is what the reverse proxy, the server that relays incoming requests to the application, has to pass along properly.